`legal-risk-assessment` is a skill in the Legal plugin for Claude that assesses and classifies legal risks. It uses a severity-by-likelihood framework that includes escalation criteria. The listing suggests it for evaluating contract risk, assessing deal exposure or classifying issues by severity. Its results, like every output of the plugin, should be reviewed by licensed attorneys.